# Design note: is Claude Code agent view the right way to run this work in parallel?

**Proposal.** Run a bug fix, a pull request review, and a flaky-test investigation at the same time, using agent view, the Claude Code screen opened with `claude agents` for dispatching and watching background sessions. Agent view is in research preview.

**Constraints**

- *Usage.* Background sessions are subject to rate limits and consume subscription usage the same way interactive sessions do. Ten parallel agents would spend quota roughly ten times faster than one.
- *Location.* The sessions are local. They run on the developer's machine and are preserved when it sleeps, but a shutdown stops them.
- *Uncommitted edits.* A worktree that Claude created for a session is removed when that session is deleted in agent view. Changes made there have to be committed beforehand. Some worktrees do remain on disk after deletion.

**Alternatives**

| Need | Option |
| :- | :- |
| Several sessions that coordinate by messaging each other | Agent teams |
| Sessions that run in a managed cloud environment instead of locally | Claude Code in the cloud |
| Claude coordinating parallel cloud sessions from one conversation and reporting which need you | Projects |
| Sessions you already run passing findings to each other | Cross-session messaging |

**Decision.** The three tasks are independent, the developer will dispatch each one, and the machine will stay on or asleep while they run, so agent view fits. If the machine had to be shut down mid-task, the local sessions would stop, and Claude Code in the cloud or Projects would be the options to evaluate.